Session budgets are the tool for capping spend in Claude Managed Agents. They fill that role because task budgets are not available in Managed Agents. A task budget is a separate beta feature of the Messages API: an advisory token allowance for an agentic loop, set in `output_config.task_budget` on select models with the `task-budgets-2026-03-13` beta header. An agent that runs on Managed Agents uses a session budget in its place.